**`kubectl apply` and MCP tunnel setup**

`kubectl apply` installs of a Claude Enterprise MCP tunnel require one particular certificate option: your own server certificate. Under that option, setup doesn't run. The repair steps for running setup again, or for running it with a new setup token, therefore start no setup on such an install, nor on any other install that chose its own server certificate. For a research preview tunnel in claude.ai, the repair instructions cover release 3.0.0 and later only.